A freelance developer who builds websites for small shops has used Claude Code for a few months and wonders whether the people who make it work with it the same way she does. She would rather watch their ordinary routine than read a list of features.

The Code with Claude session "How we Claude Code" is aimed at that question. Its description promises attendees that they will "see how Anthropic engineers actually use Claude Code day to day." The subject is the engineers' everyday practice with the tool. According to the same description, attendees configure a real repo the way Anthropic does internally, and afterwards they run one task both stock and tuned so that they can see the difference themselves.